A documentation-site helper needs to run the site's build command and fix broken links in Markdown files. It never looks at a screen or moves a mouse, yet its developer assumed that shell and file-editing abilities came bundled with Claude's desktop-control setup.

Since February 24, 2025, they have been available separately. That release updated two tools on the Claude API:

- `bash_20250124`, the bash tool
- `text_editor_20250124`, the text editor tool

Each kept the same functionality as its previous version, but was decoupled from the computer use system prompt and made independent of computer use. Neither required a beta header, unlike `computer_20250124` from the same release.

A newer editor followed on July 28, 2025. `text_editor_20250728` fixed some issues from previous versions and added an optional `max_characters` parameter that controls truncation length when viewing large files.